**Can I feed Claude Code config into self-hosted environment sessions from a Kubernetes ConfigMap?**

*Our runners are Kubernetes pods. I'd rather not rebuild the image every time a skill changes. Is a ConfigMap an option?*

Yes, on Linux with Claude Code v2.1.339 or later. In Claude Code self-hosted environments (public beta on Team and Enterprise plans), the runner seeds each session's config from its host config directory, which is `~/.claude` by default. Mount the ConfigMap or Secret read-only at that directory, or at or below one of the Claude Code folders inside it, such as `hooks/` or `skills/`.

Don't put credentials in the volume, since sessions can read its files. The runner captures its snapshot of host config once at startup, so changed config takes effect only after a runner restart.